**When a connector's details need to change**

Suppose the URL of a remote Model Context Protocol (MCP) server changes after you added it to Claude, or you want other details to be different. Claude needs the existing entry gone before the new values go in, so you remove it and then go through the add steps again using the updated information. Remove-and-re-add is how a custom connector is edited.